**A wrong figure with no working shown**

An aquarium supply app calculates how much water conditioner to add after a partial water change. Its prompt ends with "Reply with the number only," so the value drops neatly into a field. Every so often the figure is off. The app calls Claude Opus 5.6 with adaptive thinking, where Claude decides per request whether to reason, at `medium` effort.

This is a known behavior. At `low` or `medium` effort, the two lowest settings for how readily Claude thinks, Claude Opus 5.6 (`claude-opus-5-6`) occasionally skips steps and miscalculates when asked for only a number.

The remedy on the Claude API is to have the model work out the calculation. The developer replaces the number-only instruction with a request to go through tank volume, percentage replaced and dose step by step, and the app then takes the final figure from the reply.